A physics tutoring app sends students' multi-step problems to Claude through the Claude API. The developer wants Claude to work a problem through before it replies, and wants some say in how much of that work comes back.

Thinking is the Claude Platform feature for this. It lets Claude reason through a problem before it answers, and the developer chooses how much of that reasoning they see. It is configured through the `thinking` field of the request, and responses carry `thinking` blocks. An app can show a summary of the thinking as it streams in, followed by the answer.

If the tutor also calls a calculator tool, adaptive thinking reasons before the first call when the request calls for it, and after a tool result when that result calls for it. To confirm whether Claude thought on a given request, the code looks for `thinking` blocks in the response.